The Call Queues and Carrier Reseller tables in the Zoom plugin's granular OAuth scopes reference contain only Zoom Phone scopes that end in `:admin` or `:master`, and neither table has an unsuffixed variant. The Call Logs table differs: scopes with no suffix, such as `phone:delete:call_log` and `phone:read:list_call_logs`, appear there on endpoints that act on a user's call logs, call history or AI call summary. The Zoom plugin is a partner-built Claude plugin in anthropics/knowledge-work-plugins.